**How to report a vulnerability in the Claude for Financial Advisors plugin**

Claude for Financial Advisors is an Anthropic plugin that gives financial advisors ready-to-run workflows for Claude Cowork. It lives in the GitHub repository anthropics/claude-for-financial-advisors, which Anthropic maintains, and the repository's SECURITY.md file sets out how to report a security issue. The steps below follow that policy.

1. **Check that the issue is in scope.** The policy covers the contents of the repository, meaning its skill, agent and connector definitions. A vulnerability in one of the third-party services that the plugin connects to, or in Claude itself, should be reported to the respective maintainers.

2. **Keep the issue off the public tracker.** Anthropic asks anyone who finds a security issue in the plugin to report it responsibly and not to open a public GitHub issue.

3. **Find the program guidelines.** Anthropic's security program is managed on HackerOne, and its guidelines are on the Anthropic HackerOne page at hackerone.com/anthropic.

4. **Write the report.** The policy asks for four things:
   - a description of the issue;
   - steps to reproduce it;
   - its potential impact;
   - a suggested fix, if you have one.

   Only the last item is conditional, so a reporter without a fix to propose can send the other three.

5. **Submit it.** Validated vulnerabilities are reported through the HackerOne submission form, which SECURITY.md links to.